**Could someone give me a complete curl command for deleting a Claude memory store on Amazon Bedrock? I'd like something I can paste into a terminal.**

This command calls the Claude API's beta Delete a Memory Store endpoint on Amazon Bedrock:

```bash
curl https://bedrock.$AWS_REGION.amazonaws.com/anthropic/v1/memory_stores/$MEMORY_STORE_ID \
    -X DELETE \
    -H 'anthropic-version: 2026-10-21' \
    -H 'anthropic-beta: managed-agents-2026-04-01' \
    --aws-sigv4 "aws:amz:$AWS_REGION:bedrock" \
    --user "$AWS_ACCESS_KEY_ID:$AWS_SECRET_ACCESS_KEY" \
    -H "x-amz-security-token: $AWS_SESSION_TOKEN"
```

Before running it, set `AWS_REGION`, `AWS_ACCESS_KEY_ID`, `AWS_SECRET_ACCESS_KEY` and `AWS_SESSION_TOKEN`, and put the store's `memstore_...` ID in `MEMORY_STORE_ID`. Verify that last variable in particular: the deletion can't be undone, and no other store can take the ID. A 200 response carries `"type": "memory_store_deleted"`.